Delegation is one of the four competencies in the 4D Framework for AI Fluency, alongside Description, Discernment and Diligence. It means deciding what work should be done by humans and what work should be done by AI. Delegation is paired with Diligence, which is taking responsibility for how you use AI, in the Delegation-Diligence loop, the part of the framework that guides higher-level decisions about when to use AI.